**In Rust, how do I know whether Claude refused my request or just ran out of room mid-answer?**

Check `message.stop_reason`. In the Claude API's Rust SDK (beta) it's an `Option`, so you match on `Some(...)` with the `StopReason` enum from `anthropic::types::messages`. `StopReason::Refusal` means the model refused, and `message.stop_details` carries the details. `StopReason::MaxTokens` means the reply was cut off, so raise `max_tokens` on the request.

```rust
use anthropic::types::messages::StopReason;

match message.stop_reason {
    Some(StopReason::Refusal) => eprintln!("Refused: {:?}", message.stop_details),
    Some(StopReason::MaxTokens) => eprintln!("Cut off: raise max_tokens"),
    _ => println!("{}", message.text()),
}
```

The `max_tokens` value is the third argument to `MessageCreateParams::new`. If you're continuing a conversation, don't pass a refused reply to `add_message()`.